Tidiness is a habit for the sole operator of a translation bureau's glossary agent: when a new version of anything arrives, he unpacks it over the old one and deletes the leftovers, all during the downtime slot.

An upgrade of self-hosted Claude Managed Agents is organized the other way around. Preparation happens before the maintenance window, the period when the server is unavailable. In that earlier phase he extracts the new release and gives it a copy of the settings the deployment uses now, leaving the originals as they are.

The cleanup waits as well. The old archive, the old images and the old settings are all kept, because a rollback relies on them. The same approach applies on Kubernetes and on Docker Compose; the particular files to copy differ between the two.